**Which errors should my Get External Storage handler expect?**

*I'm writing error handling around the call that fetches an External Storage in the Claude API. Is there anything specific to this endpoint, and where in the response would I read it?*

The beta endpoint `GET /v1/organizations/external_storage/{external_storage_id}` lists one endpoint-specific error code: `invalid_storage_arn`, which comes with HTTP status 400. The code appears in the response body as the value of `error.details.error_code`, so check that field rather than the status alone.

Your handler should also cover the Claude API's general HTTP errors, since any method, this one included, can return those as well.